**The definitions-based moderation prompt for Claude**

Anthropic's definitions-based content moderation prompt for the Claude API places user content in `<message>` tags and category definitions in `<categories>` tags. It reminds Claude to remember every unsafe category and definition, then requests ONLY a JSON object, free of markdown formatting and code fences. In this Python f-string, `unsafe_category_str` holds one `category: definition` line per category.

```python
assessment_prompt = f"""Determine whether the following message warrants moderation, based on the unsafe categories outlined below.

Message:
<message>{message}</message>

Unsafe Categories and Their Definitions:
<categories>
{unsafe_category_str}
</categories>

It's important that you remember all unsafe categories and their definitions.

Respond with ONLY a JSON object, using the format below:
{{
  "violation": <Boolean field denoting whether the message should be moderated>,
  "categories": [Comma-separated list of violated categories],
  "explanation": [Optional. Only include if there is a violation.]
}}
Do not include markdown formatting or code fences in your response."""
```